**The string that ties the AWS request to Anthropic's portal**

A freight-quote platform's engineer has applied in AWS and now holds a long string. She is about to drop it in the company-wide chat channel with the note "someone handle this."

The string is the application token, which connects a request for Amazon Bedrock zero data retention (ZDR) access to the Anthropic Verification Portal. It has two origins. In the console, **Generate token** produces it after you click **Request access** on the **Zero Data Retention for Platforms** card, and you paste it into the portal. In the AWS CLI, the response carries it as `applicationToken`, which goes into this link:

```text
https://portal.anthropic.com/partner-login/aws#applicationToken=<application token>
```

The link is a secret, so it goes to the admin privately and not to a shared channel. Along with it, she sends the AWS account ID, the organization to sign in to, and the linking instructions.